Mei wants expert guidance on hand while she builds her first Claude Code plugin, and her colleague Jonas has a local copy of the same guidance that he is editing. They need different ways to load Anthropic's plugin-dev toolkit, a set of seven skills for developing Claude Code plugins. For Mei, the toolkit's README says to install it from claude-code-marketplace:

```bash
/plugin install plugin-dev@claude-code-marketplace
```

Jonas is doing development, and for that case the README says to use the toolkit directly by pointing at its directory:

```bash
cc --plugin-dir /path/to/plugin-dev
```

He replaces `/path/to/plugin-dev` with the location of his own copy.